The user profile ID is opaque. When you create a Claude API user profile for an end customer (a customer who uses Claude through your product or platform), Anthropic gives the new profile this ID, and it holds none of the details that you provided about the customer. You then send the ID with every request that you make for that end customer.